Adding per-product active user counts from the Claude Enterprise Analytics API can count a person twice. Suppose someone used chat early in a week and later moved to the experience that adds Cowork's features to claude.ai chat: the weekly window may list them under both. Voice mode is an example of activity that may keep landing under chat or Cowork, which produces same-day overlap. On the first day, or the day access is switched off, activity may divide across products in no guaranteed way. All of these cases involve Chat and Cowork unified.